Is the Claude model behind an older service still supported, and for how long has Anthropic committed to offering it? A maintainer who inherits code that calls `claude-sonnet-5` needs both answers, because Claude Sonnet 5 is still available but is now a legacy model, with Claude Sonnet 5.6 as the current Sonnet. Lifecycle status and retirement commitments for all Claude models are kept together on one Claude Platform page, "Model deprecations", at https://platform.claude.com/docs/en/about-claude/model-deprecations.